`tasks/get` is the polling method of the Model Context Protocol (MCP) Tasks Extension, described in SEP-2663 (created 2026-04-27, status Final, a historical record of the accepted design). A client starts calling it once a `tools/call` request has returned a `CreateTaskResult`, the handle for an asynchronous task, and passes the handle's ID as `params.taskId`:

```json
{
  "jsonrpc": "2.0",
  "id": 3,
  "method": "tasks/get",
  "params": { "taskId": "<taskId>" }
}
```

For each such request made while the status is `"working"`, the server answers with a regular task response.